Computer use is a beta capability that lets Claude click, type and open apps on your machine from Claude Cowork and Claude Code inside the Claude Desktop app for macOS and Windows. It is offered on three plans only: Pro, Max, and Ultra. Team plans and Enterprise plans don't have access to it at this time.